The Tomorrow.io Weather MCP App, according to its Claude marketplace listing, is "Powered by Tomorrow.io's global weather intelligence platform." The listing states that every one of its widgets uses real-time data and works for any location the user names. A question about weather, air quality, pollen or wildfire risk is answered with a live, at-a-glance widget in place of a wall of text.